Getting an Electron app into a Zoom meeting takes five ordered steps under the guidance in the partner-built Zoom plugin for Claude. The app gathers a meeting number, a display name and a passcode/credential strategy, and it confirms that SDK authentication is finished. It then uses the meeting service to call the join/start meeting API, waits until in-meeting callbacks arrive, and finally initializes whichever controllers it requires. This sequence is the Join Meeting Pattern, an Electron Meeting SDK example stored in the anthropics/knowledge-work-plugins repository at `partner-built/zoom-plugin/skills/meeting-sdk/electron/examples/join-meeting-pattern.md`.